Someone who is hiring may ask Claude "contractor or full-time" or admit "two finalists, can't decide". They may also request "interview questions for a senior PM" or ask "what do I look for in a first salesperson". SuperMe, a plugin from the Claude marketplace, includes a skill intended for hiring questions like these, even casually worded ones, under the name `hire-someone`.